**Q: If I upload a new version of our org's plugin through the Claude API, members get it automatically unless someone pinned the served version. Have I got that right?**

You have. The Claude API's beta Create Plugin Version endpoint adds a version to an organization-owned Plugin by uploading the new version's files:

```
POST /v1/organizations/plugins/{plugin_id}/versions
```

That new version becomes the one served to members, except when the Plugin's served version has been pinned. Pinning happens when Update Plugin (`POST /v1/organizations/plugins/{plugin_id}`) is used to choose which stored version members receive. For a pinned Plugin, the upload is stored, but what members are served stays the same.